A new hire at a crop-insurance quoting tool searches platform.claude.com for a button that generates the token his server presents when members log in with Claude. He has seen it called an assertion and assumes Anthropic hands it out.

The client assertion in Sign in with Claude comes from his own side. It is a short-lived JSON Web Token (JWT) that the company's identity provider issues, and the back end uses it to authenticate the app to `auth.claude.com`. What he needs from the app's settings is one value: **Expected audience**, on the **Client authentication** tab. The JWT's `aud` claim must equal that value, so he asks whoever runs the identity provider for tokens with that audience.

An app that uses a client secret sends `client_secret` instead, and a public client has no assertion. Sign in with Claude is a Beta Service, and its behavior can change.